**Interview transcript: a product manager asks why the support agent's bill grew**

*PM:* We added one sentence to the system prompt of our Claude Opus 5.6 agent on the Messages API. What does it do?

*Engineer:* It asks for more interleaved thinking, which is the reasoning Claude does between tool calls, once a result has come back. The sentence reads:

```text
After each tool result, reflect on what it shows and plan your next step before you act.
```

Raising effort was the other option for getting the same kind of reflection.

*PM:* And more reflection costs more?

*Engineer:* It appears on the bill in two places. A round of thinking is billed as output tokens when it's produced. For the remainder of that turn, it's billed as input. Reasoning written after the first order lookup counts as input on the later requests of the same turn.

*PM:* Can't we lower `max_tokens` and cap it?

*Engineer:* That caps one request. A turn with six tool calls spans several requests, and each gets its own `max_tokens` allowance, so the loop as a whole has no bound from that parameter. To steer the full turn, we give Claude a task budget, which it treats as a target for the turn.

*PM:* Then delete the old thinking before we resend the conversation.

*Engineer:* That has a price in the cache. Interleaving puts more thinking blocks in between the tool results, so dropping or clearing one invalidates more cached content than it would otherwise. Within the loop we return every response whole, thinking blocks included, along with the next tool result.